`client.beta.organization.users.list(limit: 10)` is the Ruby SDK call for listing members through the Claude Admin API, which manages an Anthropic organization. What a program gets depends on how it reads the result. `.auto_paging_each` auto-pages, moving on to later pages by itself, while `.data` holds a single page.

```ruby
page = client.beta.organization.users.list(limit: 10)
page.data
```